**Nested conditions in Notion property filters**

Two Notion API property types need a condition placed inside an outer key when they are filtered. If the outer key is `number`, `date`, `any`, `every` or `none` and it wraps the target type's condition, the property is a `rollup`. If the outer key is `string`, `number`, `checkbox` or `date` and it wraps the matching condition, the property is a `formula`. Anthropic's notion-api skill in claude-tag-plugins, which describes both, separately marks one property type as read-only, namely `verification`.